"Can Claude's script just fetch the tide tables itself?" asks the developer of a sailing-trip planner. The app already defines a tide-lookup tool, but its sandbox is declared as `code_execution_20250825`, which supports Bash commands and file operations.

Calling the request's other tools from code inside the sandbox is programmatic tool calling. It comes with version `code_execution_20260120` of the Claude API's code execution tool, along with REPL state persistence, meaning the interactive interpreter keeps its state. Both need that version or a later one such as `code_execution_20260521`:

```python
{"type": "code_execution_20260120", "name": "code_execution"}
```

The model matters too. Claude Haiku 4.5 (`claude-haiku-4-5-20251001`) accepts both newer tool types, but neither feature is available on it, so they behave like `code_execution_20250825` there. The planner needs another supported model, such as `claude-sonnet-5-6`, for this job.